**"Acting on" a skill in SEP-2640**

"Acting on" is a defined term in SEP-2640, the MCP Skills Extension proposal created 2026-04-23 (status Final). It names a window that opens the moment a host loads a skill's `SKILL.md` into the model's context and closes, at the earliest, when that `SKILL.md` leaves context. Hosts MAY keep the window open longer but may never shorten it. Throughout the window the host holds the skill entry (its `uri`, `frontmatter` and `resources`) from which it loaded the skill.